Suppose a repository audit breaks into three independent questions: error handling, test coverage and configuration loading. In Anthropic's orchestration mode example (Python SDK, Claude API, `claude-opus-5-6`), the model writes one prompt string per question and passes the list under the `subtasks` key, the only field the schema requires. Every prompt runs as a parallel agent, and the results are gathered afterward. The custom tool that accepts this input is named `Workflow`. Fan-out of this kind consumes far more tokens than a single conversation.

```json
{
  "subtasks": [
    "Review error handling",
    "Assess test coverage",
    "Check how configuration is loaded"
  ]
}
```